**Briefing: where the Prior Authorization Review Skill gets its data**

Four outside sources feed the Prior Authorization Review Skill, the `prior-auth-review-skill` in Anthropic's anthropics/healthcare GitHub repository, which drafts prior authorization recommendations for insurance payers to review. All four are consulted during the skill's first stage, Intake & Assessment.

Three of them are MCP connectors, the healthcare servers that the skill requires as prerequisites:

- The **NPI MCP** validates the provider's credentials.
- The **ICD-10 MCP** validates diagnosis codes and retrieves their details, in a single batch call.
- The **CMS Coverage MCP** is searched for Medicare coverage policies.

These three are called in parallel. The fourth source is reached differently: CPT/HCPCS procedure codes are checked on the web, using WebFetch to the CMS Fee Schedule, and no MCP connector is involved in that lookup.

The skill also names five mistakes that Claude should avoid, and two of them concern these lookups directly. When an MCP query fails, Claude must not generate fake data in place of the missing result. Claude also must not call the ICD-10 MCP multiple times for the same codes, which matches the single-batch design of that step.

The other three mistakes concern the workflow around the lookups. Prerequisite checks are not to be skipped, existing files are not to be overwritten without checking, and the workflow is not to proceed if the current subskill (the stage being run) had errors.

Every MCP or WebFetch call is to be announced to the user before it runs and summarized after it returns, for example "Validating procedure codes via CMS Fee Schedule..."